**Six mistaken assumptions about Purview labels in Claude Enterprise**

The Compliance API can report Microsoft Purview sensitivity labels (MIP labels) for uploaded Word, Excel, PowerPoint, and PDF files in a field named `purview_sensitivity_labels`. New users often misread it in these ways.

**"An administrator has to enable it."** The feature is in beta and has nothing to turn on. Some organizations don't get labels at all, for example those with zero data retention or a HIPAA-ready Enterprise plan.

**"The values come from our Purview tenant."** Anthropic reads them out of the uploaded file, which is why Purview needs no setup. A person with edit access can change or remove them before uploading.

**"Everything that Claude reads gets a label report."** Some content arrives only as text and has no labels. Text from Claude connectors is one example. Others are Word and PowerPoint files in a claude.ai project, and Word and PowerPoint files in a chat where code execution is off.

**"A `type` of `found` gives the full set."** It lists as many as 16 labels that Anthropic found, and the `labels` array may be partial or contain nothing.

**"Every label comes with a name."** The `label_name` field, which holds the name stored in the file, is optional. File metadata and chat messages can return it, but the Activity Feed doesn't. Uploads made before December 9, 2026, have none, and some newer files don't store one.

**"Reading this field lets us block uploads."** The field describes the labels that a file had at upload. Allowing or denying an upload by label is done with label checks in Inference hooks.